# Decision guide: rolling out Claude Code through Microsoft Foundry

**Can users rely on a guided setup?** No. Microsoft Foundry has no interactive setup wizard in Claude Code, unlike Amazon Bedrock and Google Cloud's Agent Platform. Plan to supply environment variables.

**Should we pin models or trust the aliases?** Pin a specific version for every deployment. Unpinned aliases like `opus` and `sonnet` fall to Claude Code's built-in Microsoft Foundry default, which may be behind the latest release and may not be available in your account yet. When the resource lacks a deployment for that default, one of two things follows: the request fails, or Claude Code moves to an older model and shows a message starting with `Switched to <fallback> because <model> is not available`.

**Which Azure role do users need?** For Microsoft Entra ID sign-in, or a bearer token that Entra ID issued, give the identity `Foundry User` or `Cognitive Services User` on the Foundry resource. `Azure AI User` is the former name of `Foundry User` and may still be displayed. Custom roles cover needs that these two don't meet.

**Five-minute or one-hour prompt cache?** Caching needs no switch and defaults to a 5-minute time to live (TTL). For one hour, set the variable below, and expect a higher billing rate on cache writes with the 1-hour TTL.

```bash
export ENABLE_PROMPT_CACHING_1H=1
```

```powershell
$env:ENABLE_PROMPT_CACHING_1H = "1"
```

**1M or 200K context window?** If you want sessions to keep a 200K token window instead of the 1M window, set `CLAUDE_CODE_DISABLE_1M_CONTEXT=1`.